**Engines with and without a `$.telemetry` noun: a comparison**

In Claude Code, a noun is a named part of the `$` interface that plugins call, and `$.telemetry` is the one for analytics. Some engines have this noun of their own and some do not. The built-in `telemetry` mod may also be present or absent, which gives four cases.

| | Engine has its own `$.telemetry` | Engine has none |
| --- | --- | --- |
| Mod present | The engine's `telemetry` stands. | The mod's `telemetry` is added. |
| Mod absent | The noun exists, but its calls queue nothing. | A calling plugin finds no such noun. |

The top row follows from the mod's `engine.create` hook. After building its sender over `await next(e)`, the step hands up this object:

```js
{ ...{ telemetry }, ...beneath }
```

Since `beneath` comes last in the spread, its own `telemetry` wins where it has one, and the mod's fills the gap where it has none. The step replaces nothing beneath it.

Both cells in the bottom row mean the same thing to a calling plugin: "no analytics here".

Loading the mod's folder by hand is not the intended way to move from the bottom row to the top. The CLI seats the mod itself, and it is not meant to be installed or loaded with `--plugin-dir`. The manifest in its folder exists so that the mod reads like every other plugin, not so that it can stand alone.